**Is anything bulky allowed inline?**

*I get that full transcripts shouldn't be pasted into a custom results page for a Claude API eval hillclimb. But my grader scores a generated artifact, and reviewers want to see it. Link that too?*

You can show that one inline: the artifact a grade depends on is the single exception. It stops being an exception when the case belongs to the test split, where the artifact is linked like all held-out content. Transcripts, tool results and other large artifacts stay as links, because inlined they multiply by cases x reps x rounds and the page balloons. A side-by-side transcript view isn't part of the default page either; add it only when the user asks for one.